**Q: On Claude Mythos 5, I forced a tool call purely to get structured data back. What's the replacement on Claude Mythos 5.2?**

Forced `tool_choice`, whether `any` or `tool`, returns a 400 error on Claude Mythos 5.2. You have two substitutes. One is JSON outputs. The other is to keep the tool, set `tool_choice` to `auto`, give an explicit instruction to call it, and mark it `strict: true`.

Check one thing before choosing: whether your organization uses customer-managed encryption keys. If it does, neither strict tool use nor JSON outputs is available for Claude Mythos 5.2. The approach in that case is `auto` with the instruction, plus validation of the tool input in your own code.